Pasting a table into a Claude prompt turns all of its rows into input that is sent again with each request; for the 1,862-row public CSV that Anthropic tested, that meant roughly 91,000 input tokens every time. When the questions call for calculation, such as adding up a column, counting rows that match a condition, grouping records or narrowing by date, keep the data out of the prompt. Upload it through the Files API and have Claude query it using code execution.